**`auto_update` in the Claude Science desktop app for Windows**

`auto_update` is a setting under `[update]` in `config.toml` for the Claude Science desktop app on Windows. Administrators who distribute the app themselves set it to `false` to turn off the background update check:

```toml
[update]
auto_update = false
```

Ordinarily the app checks for updates in the background and shows **Update available** when one is ready, and choosing **Restart to update** installs it. The app has closed, with access ending on December 16, 2026 (January 8, 2027 for Enterprise), and Claude Science is now in Claude.